Threshold compaction (beta `compact-2026-01-12`) cannot shorten a Claude message thread in place. The thread is append-only, which rules out replacing earlier turns with the summary. The API also doesn't store the response containing the `compaction` block, so appending it and continuing is impossible too. Start a new thread from the summary instead. With async tools there is a caveat: the new thread can't accept the later results of a tool call that is still running.